Testing Zoom Team Chat webhooks against a local server requires an HTTPS address that can be entered in Zoom Marketplace, such as `https://abc123.ngrok.io/webhook`. The webhook guide in the partner-built Zoom plugin (Anthropic's knowledge-work-plugins repository) obtains one with two commands, the first a global npm install and the second exposing the server on port 4000:

```bash
npm install -g ngrok
ngrok http 4000
```

The developer then copies the resulting HTTPS URL, including the `/webhook` path, into Zoom Marketplace. The tool providing that URL is ngrok.